**Q: Why would environment variables in my terminal matter for a Docker Compose restore of self-hosted Claude Managed Agents? It's a database job.**

A: Compose passes certain values from your terminal to your server, and the server uses them for model calls. Clear them before you run any Compose command in the restore:

```bash
unset ANTHROPIC_BASE_URL ANTHROPIC_API_KEY ANTHROPIC_AUTH_TOKEN
```

If any of the three is still set, the server ends up making model calls with your terminal's base URL, API key, or auth token. Use this same terminal for every `docker compose` command in the restore rather than opening a new one midway.